# Loud and quiet signals from a self-hosted environment

Problems with self-hosted sandboxes in Claude Managed Agents (beta) don't all announce themselves. A self-hosted environment is a work queue, and a worker process on your infrastructure claims sessions from it. Three situations show how differently trouble can surface.

**Loud: an unsupported resource.** Only `memory_store` resources are supported. A session that includes a `file` or `github_repository` resource gets a 400 error, and scheduled deployments that target such an environment follow the same rule. The message won't tell you which type is at fault: "Environment env_... is a self-hosted environment. `resources` are not supported with self-hosted environments."

**Quiet: nobody is serving the queue.** This Python code runs without complaint whether or not a worker is connected:

```python
session = client.beta.sessions.create(agent=agent_id, environment_id=environment_id)

client.beta.sessions.events.send(
    session.id,
    events=[
        {
            "type": "user.message",
            "content": [{"type": "text", "text": "List the files in your working directory."}],
        },
    ],
)
```

The session sits in the queue until some worker claims it. With none connected it stays queued and doesn't fail, so the absence of an error says nothing about the worker. Check the `workers_polling` queue statistic, which should be at least 1.

**Misleading: a worker that isn't counted.** On Claude Models on Google Cloud (Anthropic managed), where you write the worker yourself, `workers_polling` includes only workers that send the `Anthropic-Worker-ID` header. Start the worker with the environment ID and an ID shared with no other worker, and send that unchanged ID in the header on every poll for work. A zero can otherwise mean a missing header and not a missing worker.